**Triage Notes: Four "Webhook Never Arrived" Tickets**

All four tickets came from teams using Claude Managed Agents webhooks, which are HTTPS notifications keyed by `data.type`. Each had a different cause.

**Ticket 1: "Grader results are never picked up."** The access log showed requests arriving and being acknowledged. The handler tested for `span.outcome_evaluation_end`, which is an SSE stream event type. The webhook value is `session.outcome_evaluation_ended`. The same file compared against `session.status_idle` where `session.status_idled` was needed. Resolution: remove the stream constants from the webhook code, as the two vocabularies are separate.

**Ticket 2: "No notification when a self-hosted work item changed."** The team had subscribed to all four `environment.*` types. Working as designed: an environment's self-hosted work items emit no webhook events, and neither do individual memories or memory versions. No subscription alters that.

**Ticket 3: "Subscribed to `deployment_run.failed` this morning, but last night's failed scheduled run is missing."** Delivery is decided when the event is emitted, and this endpoint was not subscribed then. A later subscription does not backfill. Resolution: fetch the deployment run for `error.type` and `error.message`, and in future add a type before the feature that relies on it goes live.

**Ticket 4: "Everything stopped at once on staging."** The endpoint's `disabled_reason` read `auto-disabled: endpoint URL resolved to an invalid address`. The staging hostname had been pointed at an internal address. Anthropic requires a public IP when it connects and disables the endpoint immediately otherwise. Resolution: restore public resolution, re-enable the endpoint in the Console, and fetch the affected resources, because events from the disabled period will not be replayed.